Faced with a job as big as reviewing hundreds of documents, an agent can write a script that fans the work out, perhaps one agent per document, and merges the results afterward. On self-hosted Claude Managed Agents, your own server executes that script in the background. Each such execution is called a workflow run, and the capability as a whole is named dynamic workflows. It is currently in beta.